**Q: What's the minimum bar for the research output in the clinical-trial-protocol skill, whether it's a device or a drug?**

Seven quality checks apply to all interventions in the research step of Anthropic's clinical-trial-protocol skill (healthcare plugin, anthropics/healthcare repository). At least 3-5 similar trials must be identified, and the study designs must be appropriate for the intervention type. The primary endpoint recommendations must be clear, and sample size considerations must be provided. The FDA guidance must be relevant to the intervention or indication, the duration recommendations must be realistic, and the population criteria must be specific enough. Separate checklists add further items for devices only and for drugs or biologics only.